# Diagnosis Drill: Five HTTP 400 Errors in the Claude Messages API

Each case describes a request to the Claude Messages API and gives the `error_code` that comes back. Every error here has HTTP status 400. Four cases involve compaction, which summarizes or adopts `user` and `assistant` content from `messages` and uses a `compaction` block.

**Case 1.** A client puts the `compaction` block inside a `system` message.
*Answer:* `compaction_block_misplaced`. The same code applies whenever the block is anything other than the first block of the conversation.

**Case 2.** The final turn of a compaction request comes from the `assistant` and is not finished.
*Answer:* `compaction_incomplete_turn`.

**Case 3.** The `messages` list contains neither `user` nor `assistant` content that could be summarized or adopted.
*Answer:* `compaction_nothing_to_summarize`.

**Case 4.** A long conversation has referenced many different tools, more than a `compaction` block is able to record.
*Answer:* `compaction_too_many_tool_references`. The count that matters is the number of distinct tools.

**Case 5.** A request includes PDFs that hold too much text.
*Answer:* `document_text_limit_exceeded`, and the fix is to send less text. PDFs are one of two triggers. The code also appears when the request's cited documents and web search results could be split into too many sentences.

The `details` object of each error carries the same code again. In case 5 it is a `DocumentTextLimitExceededErrorDetails` object:

```json
{"error_code": "document_text_limit_exceeded"}
```